To learn which version of a Claude Code plugin is installed, in what scope, and at which path, read the install record that Claude Code keeps on disk. Every install has an entry there with `version`, `scope`, and `installPath` fields, and the file is `~/.claude/plugins/installed_plugins.json`. If you want the plugin's own files and not the metadata about them, look in the neighboring directory, `~/.claude/plugins/cache/`.